**Q: When Claude wants an MCP tool, does it just run the tool itself?**

In an application where your server holds the Model Context Protocol (MCP) client, Claude does not execute the tool. Having decided that it needs one, Claude responds with a tool use request, a reply that asks for a tool to be run with arguments Claude specifies.

Your server has to recognize that reply and act on it. It asks the MCP client to execute the tool using Claude's arguments, and the client sends a `CallToolRequest` to the MCP server.

For a question like "What repositories do I have?", Claude's tool use request goes to your server, your server passes it to the MCP client, and the client's `CallToolRequest` reaches the GitHub MCP server.